**The issue-tracking connection in Claude Tag project tracking**

An issue-tracking connection links a Slack channel to a tracker such as Linear, Jira or Asana. For project tracking with Claude Tag (Claude addressed as `@Claude` in Slack), this connection is optional. When a channel has it, Claude adds tracker state to the project digests it posts. When a channel lacks it, digests still work, but they draw from channel history only.